The catalog builder at a city library system stops fetching as soon as a batch comes back smaller than requested, a habit carried over from database queries. Some nights the catalog ends early and known plugins are missing.

List plugins in the Plugins API for Claude Enterprise organizations can return a short page, or one with no rows, while more results remain. Row count is therefore the wrong stop signal. Each response carries `next_page`, a cursor that marks where to continue. Pass it unchanged as `page`, and stop only when it is `null`. The cursor is opaque: never parse, edit, or construct it.

In this Python sketch, `get_json` and `save_rows` are the library's own helpers:

```python
params = {"limit": 100}
while True:
    body = get_json("/v1/organizations/plugins", params)
    save_rows(body)
    if body["next_page"] is None:
        break
    params["page"] = body["next_page"]
```